**Q: Checking my reading of `anthropic_beta_claude_tag_slack_channel`: the `slack_grid_channel` level in `sources` wraps its identifiers in a nested `slack` object instead of exposing a flat ID string. Correct?**

Yes. In this resource of the Anthropic Terraform provider, `sources` reports the settings level that each Claude Tag setting comes from, and the `slack_grid_channel` level has a read-only nested attribute named `slack`. It is described as "Slack's own identifiers for the channel under that other workspace." The nested object appears in the same form under all three of these settings:

```
sources.enabled.slack_grid_channel.slack
sources.environment_id.slack_grid_channel.slack
sources.guest_policy.slack_grid_channel.slack
```

By contrast, the `slack_channel` level holds a String directly, `slack_channel_id`. With `slack_grid_channel` you go one object deeper, into `slack`, to reach the identifiers.